**Showing the passage behind a cited claim**

To display the supporting passage next to an answer, an application can read it from the citation itself. A `search_result` block sent to the Claude Messages API stores its text as an array of text blocks named `content`. A citation of type `search_result_location` selects a slice of that array, `content[start_block_index:end_block_index]`. The complete text of every block in the slice is joined into one string, so a one-block slice gives that whole block and a longer slice gives the concatenation. That string is the `cited_text` field.